Rejoining a Claude Managed Agents session from TypeScript takes two sources of events: what has already happened and what happens next. The past comes from an async iteration over the complete history:

```ts
for await (const event of client.beta.sessions.events.list(session.id)) {
  // history
}
```

The live feed comes from a call that is awaited, and it is made before the history is read:

```ts
const stream = await client.beta.sessions.events.stream(session.id)
```

Both methods, `list` and `stream`, sit in the SDK's beta namespace, under `client.beta.sessions.events`, and both receive `session.id` as their argument.